Hannah writes Python automation for a travel agency, and the itineraries she gets from Claude on Amazon Bedrock can reach their natural end at either of two different markers. She wonders whether she must pick one marker or make two separate calls.

One call is enough, because stop sequences, the strings that force Claude to end its response, are supplied as a list that can hold several entries. Claude stops at whichever one it encounters first. The Claude with Amazon Bedrock course on Claude Academy shows this with the request "Count from 1 to 10" and its `chat` helper, which forwards the list to `client.converse` as `stopSequences` inside `inferenceConfig`:

```python
chat(messages, stop_sequences=["5", "3, 4"])
```

Hannah puts both of her markers in the list the same way. The string that triggers the stop is not included in the response.